# Self-Test: Claude Managed Agents over Raw HTTP

Answer each question before reading on. "Common headers" means `Content-Type: application/json`, `x-api-key`, `anthropic-version: 2026-10-21` and the beta header `anthropic-beta: managed-agents-2026-04-01`.

**1. An agent is running in a session and you want to cut in. Which URL do you call, and how many fields does the event need?**

Call `POST https://api.anthropic.com/v1/sessions/$SESSION_ID/events`, the endpoint that also accepts `user.message` events. One field, `type`, is enough: `{"events": [{"type": "user.interrupt"}]}`.

**2. Is a session deleted by sending an event?**

It is not. Deletion uses the HTTP method on the session's own URL: `curl -X DELETE https://api.anthropic.com/v1/sessions/$SESSION_ID`, together with the common headers, beta header included.

**3. Which request lists your agents?**

`GET https://api.anthropic.com/v1/agents` does, and it also takes the common headers.

**4. Should a file upload reuse the common headers?**

No. The upload is a form request with two headers, and it omits both the JSON content type and `anthropic-beta`:

```bash
curl -X POST https://api.anthropic.com/v1/files \
  -H "x-api-key: $ANTHROPIC_API_KEY" \
  -H "anthropic-version: 2026-10-21" \
  -F "file=@path/to/file.txt"
```

**5. An agent declares an MCP server (an external tool server) with `"name": "my-tools"` in `mcp_servers`. What goes in `tools`?**

The agent lists `{ "type": "mcp_toolset", "mcp_server_name": "my-tools" }`, with a value that matches the server's `name`.

**6. Must the `agent_toolset_20260401` entry be removed to make room for it?**

No. The `mcp_toolset` entry and the `agent_toolset_20260401` entry can appear side by side in one `tools` array.